`forceLoginOrgUUID` limits sign-ins to Claude Code with a developer's own Claude account, and `allowedAdminConsoleOrgUUIDs` does not. When such a sign-in happens, Claude Code ends the organization sign-in and removes the copy of the Enterprise Admin Console settings stored on the computer. Requiring the organization sign-in doesn't close the gap: on a computer with that requirement, a claude.ai login still starts sessions on the Anthropic API, and the organization's settings don't apply to them.